**I built several custom skills and Specialists in the Claude Science app and I'd like backups. One skill won't download, though. What gives?**

Check whether it's marked **Draft**. The standalone Claude Science app can't download draft skills, but you can copy their folders from the **skills** folder inside your **orgs** folder.

For other custom skills, open **Settings > Skills**, select a skill, and choose **Download skill** from its menu. You do this once per skill.

Specialists are saved by hand. Open **Settings > Specialists**, select one, and copy its **Instructions**. Write down its description, skills, and connectors as well, then repeat for the next Specialist. The steps in Settings need access to the standalone app.